A job-board agent saves a note about every listing it screens. Most listings close within weeks, the notes stay behind, and the count is climbing past 8,000.

Now is the time to prune. A memory store in Claude Managed Agents (beta) holds up to 10,000 memories, and once it is full, new memories can't be written. Stale or redundant memories are removed one at a time with `DELETE /v1/memory_stores/{memory_store_id}/memories/{memory_id}`, ideally before the store fills. In Python, with `mem` as the note for a closed listing:

```python
client.beta.memory_stores.memories.delete(
    mem.id,
    memory_store_id=store.id,
)
```

From a terminal, the equivalent is `ant beta:memory-stores:memories delete`. Deleting a memory doesn't delete its versions, the snapshots recorded at each change, so the audit trail still covers it. Those past versions might be deleted after 30 days.